"Pedagogy posture" is a setting in the legal-clinic plugin (anthropics/claude-for-legal) that determines how much the plugin's skills do and how much the law student does. A supervising attorney chooses it through the `build-guide` skill from three options: guide, assist or teach. "Guide" is the default. Under it, the skill produces structure, students fill in substance, and the skill gives feedback. `build-guide` describes the posture this way: "Balanced — most clinics start here."